Someone who wants structured training on MCP, the Model Context Protocol, beyond an introductory level can find an 11-lesson course on Claude Academy. Its outline moves from protocol features to communication mechanics and then to a final check of understanding, under the headings "Core MCP features", "Transports and communication" and "Assessment and next steps". The title to look for in the Academy's course list is "Model Context Protocol: Advanced Topics".